# Design note: bounding the `web_fetch_20250910` tool for a reading assistant

Our reading assistant summarizes articles through the Claude Messages API (`POST /v1/messages`), using the web fetch tool. The `tools` entry needs `type: "web_fetch_20250910"` and `name: "web_fetch"`. It may also carry `allowed_callers`, `allowed_domains`, `blocked_domains`, `cache_control`, `citations`, `defer_loading`, `max_content_tokens`, `max_uses`, `strict` and `url_sources`. We made four decisions about those options.

**Domains.** The tool offers two optional string arrays. `allowed_domains` lists domains to allow fetching from, and `blocked_domains` lists domains to block fetching from. The assistant serves two publications, so we list them in `allowed_domains`.

**Context size.** `max_content_tokens` (minimum 1) sets the maximum number of tokens that web page text may use when it is included in the context. We set it to 20000 with two caveats in mind. The limit is approximate, and it does not apply to binary content such as PDFs, so a fetched PDF is not held to that number.

**Citations.** The `citations` field holds the citations configuration for fetched documents. Citations are disabled by default, and our summaries do not use them, so we omit the field. If the product later needs them, they have to be configured there.

**URL sources.** The `url_sources` object decides which sources contribute to the set of URLs the tool may fetch. Leaving it out means that every source contributes, which suits this first version.

```json
{
  "type": "web_fetch_20250910",
  "name": "web_fetch",
  "allowed_domains": ["example.com", "example.org"],
  "max_content_tokens": 20000
}
```